Rereading his fellowship draft, a structural biologist notices that the whole plan collapses if his first assumption turns out wrong. He suspects he has locked in too much. Phase 3 of the Parameter Fixation Strategy, in the scientific-problem-selection skill of Anthropic's Bio-Research plugin, gives diagnostic questions called the Goldilocks Test. For projects with too many fixed parameters, meaning more than two defining choices held constant, it asks four things. Is he forcing a technique-application match? If one assumption fails, does everything fail? Is he more attached to how than to what? Does the project sound like "Use X to do Y in Z"? These are the skill's signs of over-constraint, against a "just right" range of 1–2 well-chosen parameters.